**Q: If I archive a tunnel, its hostname gets freed up so that some later tunnel can take it, doesn't it?**

It doesn't. The `domain` attribute returned by the `anthropic_beta_tunnels` data source, part of the Anthropic Terraform provider (`anthropics/anthropic`, in public beta), is globally unique and never reused. That holds even after the tunnel is archived.

The `domain` is the Anthropic-assigned hostname for the tunnel, and MCP server URLs whose host is a subdomain of it are routed through that tunnel. Because the value is never reused, a tunnel created later will not receive the hostname of one you archived. To list archived tunnels alongside the others, set the data source's `include_archived` argument to true, since it defaults to false.